Admins leaving Claude Enterprise for their own cloud provider have some configuration to recreate. Model access settings and custom roles are defined afresh in two places, at the provider and in the new desktop configuration. The organization's connectors don't come through the users' history import either, and their replacement is a set of managed MCP servers that admins set up. This work is part of deploying Claude Desktop on 3P, which stands for Claude Desktop on a third-party provider.